**If I enable import from claude.ai in Claude Desktop on 3P, will the feature talk to its hosts all the time? And what if a user already has the export file on disk?**

No constant traffic comes from the import feature. In Claude Desktop on third-party (3P), Import from claude.ai contacts its hosts, such as `storage.googleapis.com` and `assets-proxy.anthropic.com`, only during one stretch of the import wizard: while the user signs in to claude.ai and fetches an export.

A user who imports an export file that was downloaded earlier needs none of the import hosts. If that's the only way your users import, the feature doesn't require you to open those hosts on the perimeter firewall. Other features may still need some of them, such as `claude.ai`.